During an interactive Claude Code conversation, a message may say that a plugin change is waiting for `/reload-plugins`. It means applying the change right away would have invalidated the prompt cache, so it was held. Otherwise, changes take effect with a notice: deleting a subfolder unloads that plugin, and creating one loads a new plugin when its `.claude-plugin/plugin.json` manifest exists, except for names beginning with `.`. This happens in sessions where `--plugin-dir` points to a folder of plugins, available from v2.1.265.